Changing the agent on a Claude Managed Agents scheduled deployment can trigger a test of model support, even though the update touches no tool setting. This happens when the deployment already has `async_tools` on, the field that lets an agent continue during tool calls. Enabling that field in the first place is the other event that sets off the same model check.